A platform engineer has found that a plugin used across his company brings an MCP (Model Context Protocol) server that his team does not want Claude Desktop to use. His stopgap was a chat message asking colleagues to avoid it.

Claude Desktop v2.16120.0 (2026-09-29) added a managed configuration key for this: `deniedPluginMcpServers`, the list of blocked plugin MCP servers. Its type is an array of objects, and each object carries a `serverUrl` string. Under MDM (plist or registry deployment) he uses that key name. In local-file or bootstrap remote configuration the name differs: it is `deniedPluginServers`, inside `mcp`.

```json
{
  "mcp": {
    "deniedPluginServers": [
      {
        "serverUrl": "<string>"
      }
    ]
  }
}
```

He replaces the placeholder with the server's URL and adds one more object for each further server to block.